**Q: I've been treating `tunnel_token_id` on a tunnel rotation event as the old token that got retired. Is that right?**

A: No, it is the reverse. In the Claude Compliance API activity feed (`GET /v1/compliance/activities`), a `tunnel_token_rotated` activity records that the Cloudflare connector secret for an MCP tunnel was rotated, and its `tunnel_token_id` is the id of the newly issued token. The rotation invalidates the previous token, but the previous token's id is not recorded in this activity at all. Both `tunnel_id` and `tunnel_token_id` are required, so each rotation event tells you which tunnel was affected and which token was issued. A `reason` string is optional and can be null, so your code should handle rotations that come without an explanation.